**Q: So if I'm reading Anthropic's Terraform environment data properly, a limited-network environment can be allowed to reach PyPI or npm without those being in its allowed hosts list?**

Yes. In the `limited` network policy that the `anthropic_beta_environments` data source reports, the Boolean `allow_package_managers` permits outbound access to public package registries (PyPI, npm, etc.) beyond those listed in `allowed_hosts`, the array of domains the container can reach.

A second Boolean works the same way for a different target: `allow_mcp_servers` permits outbound access to MCP server endpoints configured on the agent, again beyond those listed in `allowed_hosts`. Both are read-only attributes under `items.config.cloud.networking.limited` in the Anthropic Terraform provider, which is in public beta.